**`context_windows[]` and `inference_geos[]`**

`context_windows[]` filters `GET /v1/organizations/analytics/usage` (Claude API, beta) by context-window pricing tier, either `0-200k` or `200k-1M`. `inference_geos[]` filters the same endpoint by inference region and accepts `global`, `us` or `not_available`, the last of which matches rows where the region is unset. Array filters such as these accept at most 100 items each.

```
context_windows[]=200k-1M&inference_geos[]=us
```